**Q: For debugging I log `resp.content` from a `.with_raw_response` call, and the helper is typed with `LegacyAPIResponse`. What should this look like on `anthropic` 1.x?**

Both parts have to change. On the `anthropic` Python SDK 1.x, the object returned through `.with_raw_response` exposes its body through methods where 0.x had attributes. `.content` becomes `.read()`, and `.text` becomes `.text()`:

```python
# 0.x
raw = resp.content
body = resp.text

# 1.x, synchronous client
raw = resp.read()
body = resp.text()
```

Apply this everywhere you touch a raw response, in sync and async code alike. With the async client the calls are also awaited, as in `await resp.read()`. Annotations that name `LegacyAPIResponse` must be replaced too. Running `pyright` or `mypy` with 1.x installed helps, because nearly every missed call site shows up as a type error.